Priya runs the backend for a tutoring app, and her school-district launch is expected to multiply traffic to Claude overnight. She wants to know whether anything restricts how quickly her company can scale up its calls.

Anthropic's changelog entry "Claude API adds ramp limits" addresses her question. It announced that the Claude API enforces ramp limits, which cap how fast an organization's token usage on a model can grow. The entry described them as rolling out to Claude API organizations.

For Priya, this means the speed of growth matters as well as the total volume. A ramp limit concerns her organization's token usage on a particular model and how steeply that usage climbs. A sharp overnight jump in traffic can produce a 429 rate_limit_error. If that happens, Anthropic's advice is to wait the seconds in retry-after, hold traffic where requests succeed, and then raise it gradually.